**Q: On my Mac I keep typing `--model` every time I launch Claude Code. Can I make Sonnet 5.5 stick?**

You can, by setting the `ANTHROPIC_MODEL` environment variable in your shell config. If `echo $SHELL` prints `/bin/zsh` (zsh is the macOS default), append the export to `~/.zshrc` and then load the change:

```
echo 'export ANTHROPIC_MODEL="claude-sonnet-5-5"' >> ~/.zshrc
source ~/.zshrc
```

After that, close Terminal completely, reopen it and run `claude`. Sonnet 5.5 is then the default for all future Claude Code terminal sessions. Swap in another supported ID, such as `claude-opus-5-5` for Opus 5.5, if you prefer a different model. The variable applies to terminal sessions.